Checking that organic post copy, captions and visual briefs are clear, inclusive and understandable is a job covered by the Social Posts Skills - Automations.app plugin in the Claude marketplace. Besides the review itself, the writer gets actionable corrections. Within the plugin, the Agent Skill that does this work is named social-accessibility-review.